**How to prepare a large organization for a Claude Code rollout**

These steps arrange recommendations from "How Claude Code works in large codebases," which Anthropic published on May 14, 2026. The numbering is one workable order, not a sequence that Anthropic prescribes.

1. **Compare your environment with the design target.** Claude Code is built around conventional software engineering environments: the repository uses Git, code follows standard directory structures, and engineers are the primary codebase contributors. By Anthropic's account, most large codebases match that description.

2. **Give the configuration an owner.** If no dedicated team exists, appoint what Anthropic calls a DRI, a single person who owns the Claude Code configuration. Anthropic regards this as the minimum viable form of ownership. Grant that person authority over settings, permissions policy, the plugin marketplace and the conventions for CLAUDE.md, the context file that Claude reads automatically. Make the same person responsible for keeping each of these current.

3. **Form a cross-functional working group early.** Bring engineering, information security and governance representatives together. Have them define requirements jointly and build a rollout roadmap. Anthropic reported that it had observed the smoothest deployments at organizations that set up such groups early.

4. **Start within defined limits.** To deal with governance questions early on, Anthropic suggests limited initial access, required code review processes and a defined set of approved skills. Skills are packaged instructions for specific task types.

5. **Expand as confidence builds.** In Anthropic's suggestion the initial limits are a starting point, and the rollout grows from them.